Where the data currently sits decides how an image or document reaches Claude from Rust. There are four possibilities: bytes, a URL, base64 data, or an uploaded file. A photo hosted online can be referenced with `ImageBlockParam::from_url("https://example.com/photo.jpg")`. An encoded PNG string goes in as `ImageBlockParam::from_base64("iVBORw0KGgo=", Base64ImageSourceMediaType::Png)`. A document uploaded earlier is identified with `DocumentBlockParam::from_file_id("file_abc123")`. These constructors belong to `ImageBlockParam` and `DocumentBlockParam`, two types in the beta Anthropic Rust SDK for the Claude API.